A support team's assistant summarizes thousands of customer reviews in a long job. The developer's first acknowledgment to Claude pastes in the opening batch of reviews and a line reading "Sentiment: mostly positive".

With async tools on the Claude API, that first acknowledgment is the call's first running result, a `tool_result` with `"status": "running"`. The draft has two problems. Content that reads like a final outcome can lead Claude to treat the call as finished. Reviews are also text from sources outside the developer's control, which should be left out of that first result. A short version does the job:

```json
{
  "type": "tool_result",
  "tool_use_id": "toolu_01",
  "content": "Started job 8. The review analysis is still running.",
  "status": "running"
}
```

The analysis itself goes into late results: later `tool_result` blocks that carry the same `tool_use_id`.